Kwame tests software for an events company. While trying out the sign-in of a new Zoom App, he edits one of the values that the frontend sends back after approval and wonders what a correct backend should do with the altered request.

The In-Client OAuth example in the Zoom plugin (zoom-apps-sdk skill, Anthropic's knowledge-work-plugins repository) rejects a mismatched `state`, the random value the backend generated and saved in the session when it issued the challenge. Its `/api/auth/token` endpoint runs this check before it exchanges the code:

```javascript
const { code, state } = req.body;

// Validate state (CSRF protection)
if (state !== req.session.state) {
  return res.status(403).json({ error: 'Invalid state' });
}
```

The example labels the step as CSRF protection. When the received state differs from the stored one, the response is HTTP 403 with the error 'Invalid state', and no request goes to Zoom's token URL.